Look at how a task breaks apart before pairing two Claude models. A pile of documents that can each be handled without reference to the others, particularly a pile too large for one context window, calls for a frontier model that hands out the pieces: the orchestrator strategy. A single sequence of steps, mostly routine with a handful of real decisions along the way, calls for a smaller model that escalates those decisions to a stronger one: the advisor strategy.